# Team conversation: freezing a plugin before a sales kickoff

Two engineers at a Claude Enterprise organization discuss `sales-toolkit`, an organization-owned plugin that is unpinned, so each new upload normally reaches members as soon as it is stored.

**Ines:** Sales wants no changes during kickoff week. Can the Plugins API hold the current version?

**Tomasz:** Yes. A successful served-version change always pins the plugin, even when it names the version already served. With the Python SDK and a `write:plugins` key:

```python
client = anthropic.Anthropic()

plugin = client.organization.plugins.update(
    "plugin_01Hq3vX8kZcN2mB7pR4tY9wL",
    served_version_id="pluginver_01Jd5sK2nQ8wE4rT6yU1iO3p",
)
```

The result shows that `served_version_id` with `served_version_pinned: true`, and later uploads are stored without being served.

**Ines:** And the week after, we unpin it.

**Tomasz:** We can't. A pinned plugin cannot be unpinned through the API or in claude.ai. Our uploads would be served only once someone chooses them.

**Ines:** What about colleagues who save edits in claude.ai?

**Tomasz:** The call sets the pin through the API, so their saves leave the served version alone until somebody chooses a version in claude.ai or a publish into the plugin goes through. It stays pinned either way.

**Ines:** Suppose a version is waiting for its content scan when we call.

**Tomasz:** The call cancels that wait. The version remains stored and is served only if someone chooses it.

**Ines:** Last one. What do we assume after a server error?

**Tomasz:** Nothing. Following any `5xx` the served version might have changed. The request is safe to repeat, so we retry with backoff to our own limit, and we get the plugin and read `served_version_id` before stopping. A `503` is usually temporary, and if it persists we choose another version or contact support.